The Attentive MCP server's campaign features let a marketer create campaigns and message groups from Claude or another AI assistant connected to an Attentive account. Content can be written for SMS, RCS, push and email, and sends can be scheduled, paused or resumed. The Claude marketplace listing notes that available channels depend on the account and its enabled capabilities, so the set of usable channels can differ between accounts.